**`discard_changes: true` on the `ExitWorktree` tool**

`discard_changes` is an input to `ExitWorktree`, the Claude Code tool that Claude uses to leave and remove a worktree (an isolated working copy) during a session. For a worktree that a `WorktreeCreate` hook created, this input decides whether removal goes ahead. If you ask Claude to remove such a worktree, expect `ExitWorktree` to refuse unless Claude passes `discard_changes: true`.